**Q: I hadn't heard of Morgan Stanley Fund Services before reading about its use of Claude. What does it do, and how big is it?**

Morgan Stanley Fund Services (MSFS) provides key back-office operations for hedge funds. Its work ranges from keeping clients' books and records to calculating what their funds are worth and serving their investors. According to Anthropic's December 18, 2026 article on Morgan Stanley, MSFS runs these operations for more than 350 hedge fund clients globally and has nearly $1 trillion in assets under administration. At that date the business was embedding agents powered by Claude Opus 5.5 in its workflows.